The Activity Feed in Anthropic's Compliance API does not record retroactively. Its history reaches back at most to the moment the Compliance API was first enabled for the organization, and anything earlier is not backfilled. Access Transparency events are an exception: for an organization enrolled in Access Transparency, these events are recorded even while the Compliance API is off. As a result, the feed can contain some Access Transparency events that are older than the first enablement.